`tool_choice` in the Messages API governs whether Claude calls a tool. Claude Fable 5 accepts four types: `auto`, `none`, `any`, and `tool`. On `claude-fable-5-2`, the two forced forms, `{type: "any"}` and `{type: "tool", name: "..."}`, return a 400 `invalid_request_error`, and the token counting endpoint rejects them the same way. For a turn that must not call tools, `tool_choice: {"type": "none"}` still works on Claude Fable 5.2.